An open-source maintainer, Declan, is setting up an agent-driven port of his parser project. He has blocked the worker agents from changing git state, and that raises an obvious question: who saves the translated work to history, and when?

In the Claude Code Migration Kit's process, commits happen at batch boundaries, and the orchestrating session makes them. Loop agents, the agents working in parallel inside a loop, do not commit. This fits the kit's `settings.json`, which denies mutating git commands because one agent running `git reset` or `git checkout` in a shared worktree destroys the other agents' in-flight work.

For Declan, this means translated outputs remain untracked files while a batch is running. When the batch ends, the orchestrating session makes the batch commit. Meanwhile `git status`, `git diff` and `git log` stay available for reviewers.